**A `403` from the MCP Inspector behind a reverse proxy**

When a request arrives with a `Host` header that the MCP Inspector web backend does not accept, the backend answers `403`. The built-in accepted set covers `localhost` and `*.localhost`, IPv4 and bracketed IPv6 literals, the hostnames of all origins listed in `ALLOWED_ORIGINS`, and the host the backend is bound to, except when that is a wildcard. A reverse proxy that rewrites `Host` to some other name falls outside this set. Add that name to the comma-separated environment variable `MCP_INSPECTOR_ALLOWED_HOSTS` to have it accepted.